Hana is drawing an architecture diagram for her company's Claude Desktop rollout and gets stuck on one arrow: does a user's question ever reach Anthropic, or does it stop at the cloud vendor?

In a deployment managed with the Enterprise Admin Console, the answer depends on the inference provider, the service that serves the model. Prompts, model responses, and tool inputs and outputs go to that provider, and tool calls go to the connectors the organization configures.

For Microsoft Foundry, Anthropic operates the Claude models and handles conversation data as an independent processor for Microsoft. For Claude Platform on AWS and for Claude Models on Google Cloud (Anthropic managed), conversations are sent to Anthropic. One connector adds an arrow of its own: the remote Microsoft 365 connector is hosted by Anthropic, so its tool inputs and outputs pass through Anthropic's infrastructure.